**`getVODChannels` and `createVodChannel` (Zoom Events API)**

`getVODChannels` lists Video On-Demand (VOD) channels in the Zoom Events API, and `createVodChannel` creates one. The first is a GET request and the second a POST request. Unlike tickets, which are reached through an event ID, these channels live under a hub, so the path takes `{hubId}`. The partner-built Zoom plugin for Claude files both under its Video On-Demand tag.

```
GET  /zoom_events/hubs/{hubId}/vod_channels
POST /zoom_events/hubs/{hubId}/vod_channels
```